`role_ids` and `display_name` are the replacement fields for two Admin API response fields dropped in Claude API version `2026-10-21`. RBAC groups stop returning `roles`, and callers use `role_ids` instead. RBAC roles stop returning `name`, and callers use `display_name` instead.

| Object | No longer returned | Use |
|---|---|---|
| RBAC group | `roles` | `role_ids` |
| RBAC role | `name` | `display_name` |